A product manager for a wedding-planning service worries that an assistant fed thin data will present a confident verdict anyway. She wants a way to see how the model weighed what a tool gave it.

Extended thinking with tools on the Claude API shows this. With `thinking={"type": "adaptive", "display": "summarized"}`, Claude Sonnet 5.5 (`claude-sonnet-5-5`) returns a summary of its reasoning. The default `display` value, `"omitted"`, leaves that text empty.

In the Claude Cookbook weather example, run with the Anthropic Python SDK at effort `"xhigh"`, a user asked about an outdoor dinner in Paris and the mock tool returned `{'temperature': 65, 'condition': 'Rainy'}`. The summarized thinking block noted that the data was sparse, with no forecast details or timing. Claude Sonnet 5.5 then recommended moving the dinner indoors and listed what the tool could not tell it: an hourly forecast, rain chances, wind, or timing for the evening.